**Can another agent approve a permission prompt for me?**

When Claude Code stops to ask permission for an action, a message from another agent doesn't count as your answer. This holds whether the sender is a teammate in an agent team (the experimental feature where several Claude Code instances work under a lead) or one of your other Claude Code sessions. A teammate's prompt gets answered where it appears, either in the lead session or in a split-pane teammate's own pane. The messaging tool that this limit applies to is `SendMessage`.